Organization webhook endpoints, a beta feature of the Claude API, are turned on by Anthropic for each organization separately. Until that has happened for a given organization, its calls to `POST /v1/organizations/webhooks/{webhook_endpoint_id}/regenerate_signing_secret`, which replaces a webhook endpoint's signing secret, return `404`. This holds even when the required header `anthropic-beta: webhooks-2026-10-07` is present. The feature is not available to organizations with HIPAA readiness enabled.